To pick a model for a Claude agent that reasons between tool calls, check its ID by family. Haiku offers `claude-haiku-5-5` and `claude-haiku-4-5-20251001`. Sonnet has `claude-sonnet-5-6`, `claude-sonnet-5-5`, `claude-sonnet-5`, and `claude-sonnet-4-6`. For Opus there are `claude-opus-5-6`, `claude-opus-5-5`, `claude-opus-5`, `claude-opus-4-8`, `claude-opus-4-7`, `claude-opus-4-6`, and `claude-opus-4-5-20251101`. Mythos covers `claude-mythos-5-2`, `claude-mythos-5-1`, `claude-mythos-5`, and `claude-mythos-preview`, while Fable includes `claude-fable-5-2`, `claude-fable-5-1`, and `claude-fable-5`. These are the models supported for Claude Platform's thinking-across-tool-calls example.